Leilani joined a freight-tracking company on Monday and inherited a repository she has never seen. Claude Code completes her tickets, but afterward she types "why did you do it that way?" so often that it has become a second step in every task.

The Explanatory output style supplies those answers without the extra prompt. An output style is a set of instructions that applies to every response in a session. In Explanatory, Claude does the task the way it does in the Default style and adds short explanations of why it made its choices. Each one appears in the conversation, before or after the code it concerns, in a block labeled `Insight`.

The style suits anyone getting to know a codebase or wanting the reasoning along with the change. Leilani selects it by running `/config` and choosing **Output style**, then Explanatory.